The Claude Cookbook extended thinking notebook pairs `output_config={"effort": "xhigh"}` with a small constraint-satisfaction puzzle so that Claude Sonnet 5.5 reliably produces thinking blocks. The puzzle asks for every valid ordering of five talks in five consecutive slots under five constraints. The pairing is needed because adaptive thinking lets Claude Sonnet 5.5 skip thinking, most likely on easy prompts and at lower effort. The relevant Python SDK arguments are:

```python
thinking={"type": "adaptive", "display": "summarized"},
output_config={"effort": "xhigh"},
```